**Q: New to MCP Events. If my client forgets to call `events/unsubscribe`, does the webhook subscription leak forever?**

Usually not. In the MCP Events extension (SEP-3415, created 2026-10-05), a webhook subscription lives under a TTL that the client refreshes, and it expires when the refreshes stop. `events/unsubscribe` is therefore not required for correctness. It is an eager cleanup that frees server resources and stops deliveries immediately instead of waiting for the TTL to run out.

No-expiry subscriptions are the exception. They never lapse, so `events/unsubscribe` is the only cleanup a client can initiate for them. A server that grants no expiry MUST NOT count on ever receiving that call.